**The git status check in Claude Code auto mode**

Auto mode in Claude Code includes a git status check that can report a repository's tree as clean. Version 2.1.236, released on August 19, 2026, improved this check. A repository with the following git setting could no longer fool it into reporting a clean tree:

```
status.showUntrackedFiles=no
```